**Q: I'm writing up how Claude was positioned for businesses in 2024. What made it suitable for enterprise use back then?**

The evaluation set of the Claude Cookbook guide on retrieval augmented generation, published July 2, 2024 and written for the Claude 3 era, listed four capabilities:

- A 200K token context window.
- Tool use, which allowed integration with specialized applications.
- Multimodal input.
- Enterprise-grade security and data handling for sensitive information.

Date the list in your write-up. It records what made Claude suitable for enterprise use cases at that time, so the 200K token figure and the other three items belong to the Claude 3 era and are not a description of current models.